**Client-side pre-resizing for Claude API coordinates**

Pre-resizing means shrinking an image in your own code to the exact size Claude would have chosen: the largest aspect-preserving size within the model's long-edge and visual-token limits. It is the most reliable way to work with Claude's pixel coordinates, because they then apply as they are to the image you sent. For a model other than Claude 4.7 and later, a 1075x1520 scan would be sent as 924x1307. Marking the full-size original still requires scaling: clamp to the resized size, then use `x * original_width / resized_width`, and likewise for y.